**My understanding is that a "needs review" flag from Launch Radar is only a pointer and our lawyer still makes the call. Correct?**

That is correct. Launch Radar is a managed-agent template in Anthropic's claude-for-legal repository that scans a launch tracker and produces a weekly radar memo of upcoming launches. Its README says the agent is not a replacement for the product counsel, the lawyer responsible for reviewing product launches, and it divides the work this way: "This agent triages. A lawyer reviews, flags, decides." Each item that the memo marks "needs review" is, in the README's words, "a lead, not a verdict." The label means a product counsel should look at that launch, and the decision about it stays with the lawyer.